**Zoom Cobrowse SDK browser compatibility**

The Zoom Cobrowse SDK, used for collaborative browsing on the web, supports Chrome 80+, Firefox 78+, Safari 14+ and Edge 80+, according to the `zoom-cobrowse-sdk` skill in the partner-built Zoom plugin for Claude (GitHub repository anthropics/knowledge-work-plugins). Internet Explorer is not supported. The skill's guide `troubleshooting/browser-compatibility.md` also covers two further constraints: limitations in browser privacy modes and the requirements around third-party cookies.